**Briefing: agent guardrails at Ramp**

*Setting.* Boris Cherny, creator of Claude Code at Anthropic, asked Ramp CTO Rahul Sengottuvelu and Staff Software Engineer Austin Ray in an Office Hours conversation how Ramp keeps the right guardrails on its agents as it scales them.

*Layers.* Sengottuvelu said Ramp had tried to implement safeguards at various levels of the stack, had built a lot of layers of defense and would continue to do so. He tied the number of layers to speed: having them lets Ramp move faster and hand agents more agency and more access. His stated principle was to give the model what it needs at every part of the stack, "but nothing more."

*Credentials.* Cherny asked whether this means going to a system such as BigQuery or Datadog and giving the agent a read-only service key. Sengottuvelu confirmed it. Ray added that Ramp puts "good old fashioned hard controls" on top, following the principle of least privilege, so that the agent never gets the opportunity to do certain things.

*Ownership.* Asked whether enforcement belongs to the security team or is federated out, Sengottuvelu answered that the security team built the infrastructure. That team helped set up the network access policies and helped get the keys, and its members are regular users of the agents themselves.

*Choice of work.* Ramp keeps searching, Sengottuvelu said, for cases where it can be sure that the worst result of a bug in the code is extremely constrained while an upside exists, and it applies agents to those problems.

*Outlook.* He said Ramp expected a massive increase in productivity, especially with the next few models, and was readying its verification loops, particularly CI and CD (continuous integration and delivery).